An MCP App in Claude has to look right at any width between 320px and fullscreen, because it always stretches to fill its container and has no fixed breakpoints to target. Container queries handle part of that responsive work. The rest draws on layout hints and CSS variables that the host passes to the app through `hostContext`.